An alert fires at a stargazing app: an object was just written to the Amazon S3 bucket that the team moved away from this morning, although the new bucket already has objects in it. The on-call developer suspects a failed migration and thinks about cutting permissions on the old bucket.

This behavior is expected with customer-owned storage for Enterprise Frontier Safeguards (EFS), a beta on Claude Platform. A bucket change doesn't take effect right away, and new Sealed Safety Data can still reach the old bucket for a while, even after the new bucket starts receiving objects.

Removing the old bucket or Anthropic's access to it at this point can lose new data. Both stay until everything in the old bucket is past the retention period and it's no longer listed under **Storage destinations**.